**Q: I've been stuck on a nasty bug for an hour and Claude Code seems to be skimming the surface. Is there a way to make it reason harder? I figure the default must be set low.**

There is: run `/effort`. The command shows the current reasoning level in Claude Code, and you can raise it for demanding work such as hard debugging or design.

Don't take it for granted that you're starting low, though. The default effort level is different from one model to another, so look at what `/effort` reports before concluding you are below the maximum. If the level isn't the explanation, check the active model with `/model` and how full the context window is with `/context`.